Before wiring anything into her home-brewing assistant, a developer wants a single terminal command proving that a second model can step in if Claude Fable 5.2 declines a prompt.

The Claude API does this with refusal fallbacks, a beta feature of the Messages API. The raw HTTP call needs four headers: the content type, the API key, the API version and the beta ID. The body names a backup model in the `fallbacks` array. If safety classifiers decline the request on `claude-fable-5-2`, the API re-runs it on Claude Opus 4.8 within the same call.

```bash
curl -s https://api.anthropic.com/v1/messages \
  -H "Content-Type: application/json" \
  -H "x-api-key: $ANTHROPIC_API_KEY" \
  -H "anthropic-version: 2026-10-21" \
  -H "anthropic-beta: server-side-fallback-2026-07-01" \
  -d '{
    "model": "claude-fable-5-2",
    "max_tokens": 16000,
    "fallbacks": [{"model": "claude-opus-4-8"}],
    "messages": [{"role": "user", "content": "Hello"}]
  }'
```

The Batches API rejects `fallbacks`, and it is unavailable on Amazon Bedrock, Vertex AI and Microsoft Foundry.